**Q: LinkedIn message length in the Common Room plugin: how long, and why?**

The maximum is 300 characters. The formats guide in the Common Room plugin's compose-outreach skill sets that cap and explains it this way: "platform limit is 400 — we target 300 to prevent overruns". According to the guide, then, LinkedIn allows 400 characters, and the skill deliberately aims 100 characters lower so that a message doesn't run past the limit. The 300 characters have to hold a personal acknowledgment, one brief sentence on why the sender reached out, and a soft invitation to connect or respond.